An `attempt` count that reaches `max_retries` does not prove that a subagent has stopped retrying, because persistent retry can push it past that number. A frame with `heartbeat: true` proves nothing about retries either, as it only signals liveness. A TypeScript Agent SDK app should remove a retry notice when the tool's result message arrives, or when a subsequent `tool_progress` message with the matching `parent_tool_use_id` is not a heartbeat and lacks retry data. The retry data in question is the `subagent_retry` field, available from Agent SDK v0.3.214.

```typescript
const shouldClear =
  message.type === "tool_progress" &&
  !message.subagent_retry &&
  message.heartbeat !== true;
```